**A header to include in Claude Enterprise scripts**

A script that manages users or spend limits through the Claude Enterprise endpoints of the Admin API follows the same versioning convention as other Claude API calls. So does code that pulls data from the Claude Enterprise Analytics API or calls the Compliance API. When reviewing such an integration, confirm that each request it makes, with none skipped, sends the API version header, `anthropic-version`.